**Q: I assumed the Anthropic Rust SDK had one organization cost report with a `retrieve` method. The compiler disagrees. What am I missing?**

There are two cost report resources, and neither has `retrieve`. Both are beta, both sit under `client.beta().organization().analytics()`, and `list` is the only method on each.

`cost_report().list(...)` takes `CostReportListParams`, calls `GET /v1/organizations/analytics/cost_report`, and yields `Page<BetaAnalyticsCostReportTimeBucket>` when awaited. `user_cost_report().list(...)` takes `UserCostReportListParams`, calls `GET /v1/organizations/analytics/user_cost_report`, and yields `Page<BetaAnalyticsCostUsersItem>`.

```rust
// params: CostReportListParams
client.beta().organization().analytics().cost_report().list(params).await
```

```rust
// params: UserCostReportListParams
client.beta().organization().analytics().user_cost_report().list(params).await
```